`stop`, the cancel function returned by `context.WithCancel(ctx)`, is what ends the session tool runner in the Go pattern for Claude Managed Agents. A goroutine defers `stop()` and calls `followSession(runCtx)`, and the same `runCtx` goes to `NewToolRunner`, so the runner that executes custom tools shares a context with the event loop. The SDK does not provide `followSession`; it is written by the developer from the regular stream-events loop.

```go
runCtx, stop := context.WithCancel(ctx)
go func() {
    defer stop()
    followSession(runCtx)
}()

runner := client.Beta.Sessions.Events.NewToolRunner(runCtx, session.ID, anthropic.SessionToolRunnerOptions{
    Tools:   []anthropic.BetaTool{runTests},
    MaxIdle: anthropic.Ptr(time.Duration(0)),
})
defer runner.Close()
```